**"Analyze patterns in user feedback"**

"Analyze patterns in user feedback" is one of Claude Academy's suggested tasks for Claude. Claude looks across user feedback and finds recurring themes and pain points. The purpose is to separate meaningful patterns from noise. The task is shown under "Try a task," together with other analysis examples such as "Analyze campaign performance" and "Analyze fundraising performance."